# Worked example: from a raw peak matrix to a HOMER run

Suppose `adata` is a raw scATAC-seq peak-cell matrix with a `sample` column in `obs`, and the goal is to find motifs in the peaks that separate two clusters. This example uses code from the PeakVI reference of the scvi-tools skill in Anthropic's bio-research plugin. PeakVI is a deep generative model for scATAC-seq data.

The pipeline function has the signature `analyze_scatac(adata, batch_key=None, n_top_peaks=50000, n_latent=20, resolution=0.5)` and hands back two objects, the processed AnnData and the trained model:

```python
adata, model = analyze_scatac(
    adata,
    batch_key="sample",
    n_top_peaks=50000
)
```

Once preprocessing is finished, the function registers the data with `scvi.model.PEAKVI.setup_anndata(adata, batch_key=batch_key)`, creates `scvi.model.PEAKVI(adata, n_latent=n_latent)` and calls `model.train(max_epochs=200, early_stopping=True)`. The latent representation goes into `adata.obsm["X_PeakVI"]`, after which `sc.pp.neighbors` with `use_rep="X_PeakVI"`, `sc.tl.umap` and `sc.tl.leiden` run. Those Leiden clusters can now be compared and the results filtered:

```python
da_results = model.differential_accessibility(
    groupby='leiden',
    group1='0',
    group2='1'
)

da_sig = da_results[
    (da_results['is_da_fdr_0.05']) &
    (abs(da_results['lfc_mean']) > 1)
]
```

Export needs `peak_bed`, a table made by splitting peak names such as `chr1:1000-2000` into `chrom`, `start`, `end` and `peak` columns. Rows for the significant peaks are saved as a headerless, tab-separated BED file:

```python
sig_peaks = da_sig.index.tolist()
peak_bed[peak_bed['peak'].isin(sig_peaks)].to_csv("significant_peaks.bed", sep='\t', index=False, header=False)
```

HOMER, MEME or chromVAR can perform the motif analysis. The HOMER command in the reference names the `hg38` genome, the directory `motif_output/` and the option `-size 200`:

```
findMotifsGenome.pl significant_peaks.bed hg38 motif_output/ -size 200
```